A project lead at a marketing agency picked the wrong cost code when creating a project and tries to blank it out, but the web app only lets her swap it for another code. Meanwhile the agency's IT administrator wonders whether his provisioning script could wipe that same code.

Both are dealing with a required project tag, a feature in beta on Claude Enterprise. On the web, the value of a required tag can be changed but never removed, so the lead should simply select the correct value. The Admin API isn't bound by that rule and can still remove a required tag's value, which means "required" doesn't protect a project from scripts. Setting tags through the Admin API uses a key with the `read:project_tags` and `write:project_tags` scopes, which the Primary Owner creates.